# Cookbook Proposals Compared: What Claude Cookbooks Seeks and What It Generally Declines

The maintainers of Claude Cookbooks, Anthropic's GitHub collection of code and guides for developers building with Claude, welcome proposals for new cookbooks that demonstrate Claude's capabilities. Their issue guidelines (`.github/ISSUE_GUIDELINES.md`) give two lists of four items each.

| The maintainers look for | The maintainers generally don't accept |
|---|---|
| Notebooks that showcase Claude API/SDK capabilities directly | Translations of external frameworks or projects into the SDK |
| Practical, real-world use cases | Notebooks that primarily promote external tools or services |
| Clear educational value with problem-focused learning | Content that duplicates existing official documentation |
| Self-contained examples that users can run immediately | Proposals without concrete implementation plans |

The right-hand list is introduced with the words "We generally don't accept", so it describes the usual outcome. The item about external tools and services applies to notebooks whose primary purpose is promoting them.

A proposal gives the maintainers the means to judge it by answering five questions, which the guidelines treat as the contents of a strong proposal:

1. **Problem statement:** What problem does this solve for users?
2. **Claude capabilities:** Which API/SDK features does this demonstrate?
3. **Learning objectives:** What will users learn?
4. **Outline:** What is the high-level structure of the proposed notebook?
5. **Differentiation:** How is this different from existing cookbooks?

Several of these parts line up with the left-hand column. The capabilities part shows whether the notebook features the API or SDK directly, while the problem statement and learning objectives speak to practical use and educational value.